Marisol runs IT for a mid-sized architecture firm that is about to roll Claude out to its designers' desktops. She wants everyone to start with the same link to the firm's project tracker and the same drafting instructions, and she hasn't decided whether staff may bolt on extras of their own.

Claude Desktop on third-party (3P) covers both halves of her question. It supports three kinds of extension: MCP connectors, skills, and plugins. As the administrator, Marisol chooses what the firm provides, such as a managed MCP server or a marketplace of plugins. She also chooses what users can add themselves. To restrict that, she sets any of four keys to `false` in the managed configuration: `isLocalDevMcpEnabled`, `skillCreationEnabled`, `userPluginUploadsEnabled`, and `userPluginMarketplacesEnabled`. Each key defaults to `true`, so users can add extensions until she changes it.